**Web search, web fetch, tool search: same cache behavior?**

*These names blur together for me. If my Claude API agent gains capabilities partway through a session, do all three hurt prompt caching equally?*

They split two against one:

| Tool | Event | Effect on prompt cache |
| --- | --- | --- |
| Web search | Enabled or disabled | System and messages caches invalidated |
| Web fetch | Enabled or disabled | System and messages caches invalidated |
| Tool search | Tool discovered | Prefix cache preserved |

Tool search differs because deferred tools, set with `defer_loading`, never enter the system-prompt prefix. A discovered definition is added to the conversation history as a `tool_reference` block instead. In practice, leave web search and web fetch in a steady state across cached requests, and use tool search for tools that should load on demand.